**`approval_status: not_confirmed_approved`**

`not_confirmed_approved` is one of three values of `approval_status` on a supplier bid in Anthropic's claude-for-manufacturing plugin, alongside `approved` and `approved_single_source`. Under the supplier-bid contract, a bid with this status is still shown in the `supplier-quote-request` comparison. Any recommendation of it names the requalification that the supplier needs first.

```yaml
supplier_id: VEND-5141
supplier_name: "Example Metalworks"
approval_status: not_confirmed_approved
```